Small details scattered through a text conversation, like a couple of vegetarians attending, one gluten-free guest, or a casual backyard setting on Saturday afternoon, can change which recipe makes sense. These are the details Claude picks out while reading a thread, and it uses them to steer what it researches and what goes into the saved note. The reading is done in Claude for Desktop on a Mac, with Messages connected by the "Read and Send iMessages" extension.